At a solar-panel installer, an engineer has two requests on his list. He wants one credential of his own that reaches both the sales and field-service workspaces for his experiments with Claude. He also wants a credential for an unattended quote generator that belongs to no employee.

The two are different types of Developer API key with different rules. The first is a personal key scoped to the organization, which organization developers and organization admins can create. The engineer has the organization developer role, so he makes it himself in the Claude Console. Each Claude API request with that key must name a workspace.

The second is a service account key, which acts as a service account. Only organization admins can create this type, so the developer role isn't enough. He sends that request to an admin.